**Who operates Claude when it is bought through Google Cloud?**

The operator is either Google or Anthropic, and that difference separates Google Cloud's two Claude offerings. If Anthropic runs the Claude API, the company has the Anthropic managed service. If Google runs the models inside Agent Platform (the Google Cloud product previously named Vertex AI), the company has Claude Models on Google Cloud (Google managed). Because each has its own setup, identifying the right one comes first.